A typo in a config file broke a podcast show-notes generator in a confusing way. The model name was misspelled, every request came back 404, and the recovery code kept re-uploading the entire editing conversation for nothing.

The generator uses message threads, the beta Messages API feature (header `message-threads-2026-08-12`) that stores a conversation briefly so later turns send only new messages. When the Claude API can't continue a thread, the continue request returns a 404 error whose `error.details.error_code` is `thread_not_found`. The response gives no reason for it. A request for a model that doesn't exist returns a 404 too, so the status code can't tell the two cases apart.

The recovery code should read `error.details.error_code` first. A value of `thread_not_found` calls for a replay, meaning the full conversation in a new create request with `system` and `tools`. Other 404s, like the misspelled model, need their own handling.